Before approving a new integration, an engineering director wants to know how much of her company's monitoring data it actually reaches. A tool that only reads logs would not help the teams that rely on dashboards and incident records.

The Datadog connector on Claude's marketplace lists 24 tools, which are the individual functions Claude can call through the connector. They cover logs, events, metrics, monitors, traces and spans, incidents, hosts, services and service dependencies, dashboards, notebooks, RUM (real user monitoring) events, and MCP feedback. Examples include `search_datadog_logs`, `get_datadog_metric`, `get_datadog_trace`, `search_datadog_incidents`, `search_datadog_dashboards` and `submit_mcp_feedback`. She can compare that coverage with what each team needs: the connector spans far more than logs, including the dashboards and incidents she was asking about.